An IT consultant setting up Claude for a client's accounting office wants to know where to look when a report pulls from the wrong system or comes out in an odd shape.

The report-builder skill in Anthropic's Small Business plugin (repository anthropics/knowledge-work-plugins) has five reference files, each with one job:

- `reference/report_spec.md` gives the spec format, with worked examples.
- `reference/data_sources.md` maps metrics to connectors, with fallbacks.
- `reference/output_template.md` sets the exact structure of the chat summary and the workbook.
- `reference/saved_reports.md` stores report definitions, appended to over time.
- `reference/gotchas.md` lists the failure modes that produce confidently wrong reports.

For a question about which system feeds a metric, the consultant would read `reference/data_sources.md`; for layout, `reference/output_template.md`.